The security model for self-hosted sandboxes also applies to self-hosted Claude Managed Agents, with two differences. First, the duties it assigns to Anthropic become yours, including securing the server, hosting memory stores, and detecting unusual usage. Second, that model suggests a separate workspace and environment for each trust boundary, but with self-hosted Managed Agents each trust level needs its own deployment: servers, their database and sandboxes.